To show what each tool did, a freelance developer wrote regular expressions that pick apart the text returned to the model, and they are awkward to maintain. The TypeScript Agent SDK already supplies the data in structured form. When an `SDKUserMessage` carries a `tool_result` block, its `tool_use_result` field holds the tool's structured output object instead of the text sent to the model.

```typescript
if (message.type === "user" && message.tool_use_result !== undefined) {
  console.log(message.tool_use_result);
}
```

The field is typed `unknown`, because its shape depends on which tool ran. The matching `tool_use` block names that tool, so the app should look up the name first and then narrow the value to the right shape. For the `Agent` tool, which runs subagents, that shape is `AgentOutput`.